**What is InfiniteWatch MCP? I saw it in the Claude marketplace.**

InfiniteWatch MCP is a connector listed in the Claude marketplace that links Claude to data held in InfiniteWatch. It brings customer interaction data, along with operational context, directly into Claude from three kinds of channel: voice calls, text conversations and web sessions. The listing describes its purpose as analyzing customer interactions, identifying trends and uncovering operational risks with InfiniteWatch in Claude. Once it is added, a person working in Claude can draw on what happened in calls, text conversations and web sessions as material for that analysis.

**I run quality assurance for a support team, and I'm not technical at all. Is InfiniteWatch MCP meant for people like me, or is it a developer tool?**

It is meant for teams like yours. The intended users of InfiniteWatch MCP are authorized sales, customer support, QA, CX and operations teams, and QA is named explicitly on that list. These teams use it by asking natural-language questions, so a question about recent calls can be phrased in ordinary words. The work happens without leaving Claude, which means the questions and the answers about customer interactions stay in the same place. The word "authorized" applies to all of the teams named: the connector is for people who are permitted to use it.

**Am I right that InfiniteWatch MCP can help evaluate agent performance, and not only summarize conversations?**

Yes. The InfiniteWatch MCP marketplace listing names evaluating agent performance among the things users can do from within Claude, and summarizing customer interactions is only one item of eight. According to the listing, users can also uncover top issues, find supporting examples, analyze trends, compare channels, identify operational risks and access relevant how-to guidance. A support lead could, for instance, ask what the top issues are, request examples that support the answer, and then compare how channels such as voice calls and text conversations differ, all in Claude.

**If I connect InfiniteWatch MCP, does Claude get to see data from every organization in InfiniteWatch?**

No. The InfiniteWatch MCP connector relies on InfiniteWatch's own authentication and on organization selection, and the organization a user selects sets the boundary. Each connection is scoped to that selected organization, and so is each individual tool call made through the connector. As a result, users can access only the data that is available to them within the organization they chose. The limit has two parts: the data must belong to the selected organization, and it must be data the user is already able to access there.

**Can InfiniteWatch MCP edit or export records?**

It cannot edit records, and it cannot perform bulk exports. The InfiniteWatch MCP connector is read-only: its job is to retrieve and analyze data that already exists in InfiniteWatch. Five operations on customer interaction data are ruled out. The connector cannot create it, modify it, delete it, export it in bulk or send it. Asking Claude to analyze a trend or summarize an existing interaction fits within what the connector does, while asking it to change or remove a stored call record, or to send that data somewhere, does not.

**I'm used to checking a connector's tool list before I add it. Which tools does InfiniteWatch MCP expose, by name?**

InfiniteWatch MCP provides eight tools: `analyze_trend`, `ask_how_to`, `ask_infinitewatch`, `compare_channels`, `diagnose_issue`, `get_examples`, `get_insights` and `summarize_interaction`. All eight operate under the connector's general rules. Every tool call is scoped to the InfiniteWatch organization the user has selected, and the connector as a whole is read-only, so these tools retrieve and analyze existing InfiniteWatch data and none of them creates, modifies, deletes, bulk-exports or sends customer interaction data.